# Worked example: one session id across two review cycles

The Claude Cookbook's scheduled repository reviewer, written with the Claude Agent SDK for Python, links each run to the previous one through a session id. Three of its `ClaudeAgentOptions` arguments change between cycles, along with `max_turns`:

```python
FIRST_RUN_BUDGET_USD = 0.25
FOLLOW_UP_BUDGET_USD = 0.20

# inside ClaudeAgentOptions(...)
max_budget_usd=FOLLOW_UP_BUDGET_USD if resume_session_id else FIRST_RUN_BUDGET_USD,
output_format={"type": "json_schema", "schema": schema},
resume=resume_session_id,
```

**Cycle 1, the cold run.** No earlier session exists, so `resume_session_id` is `None`. The SDK receives `resume=None`, and the conditional selects the $0.25 cap. The `schema` handed to `output_format` is the first-review schema, and the reply is validated against it.

The runner, `run_review`, streams the messages and stores what it needs in `outcome`, its result container. Part of the loop looks like this:

```python
async for message in query(prompt=prompt, options=options):
    match message:
        case ResultMessage() as result:
            outcome.session_id = result.session_id
            if isinstance(result.structured_output, dict):
                outcome.payload = result.structured_output
```

A second case in the same `match` handles `AssistantMessage`, printing text blocks and recording the name of each tool that the agent attempts.

**Cycle 2, the follow-up.** The persisted session id goes in as `resume_session_id`. That single value resumes the earlier session and also drops the cap to $0.20. The follow-up schema additionally requires `previous_review_id`, `previous_finding_ids` and `resolved`.

**If a cycle overruns.** Passing `max_budget_usd` or `max_turns` produces a terminal error result, `error_max_budget_usd` or `error_max_turns`, and the CLI exits non-zero. Calling code sees a raised `ResultError` that carries the subtype. The budget stop happens once spend has already gone past the cap, so a cycle can finish above $0.25 or $0.20.